Capitec Pulse cut call-center handling time by about 30%, according to the Claude customer case study on the South African bank Capitec, and client satisfaction rose by roughly 35%. The system runs on Claude through Amazon Bedrock. Its job is to work out why a client is calling before the call connects.